**We finally have a working eval. What comes next?**

*Spent two weeks building a way to score our Claude-powered summarizer. It runs and gives a number. I'm not sure what to do with that number now.*

Your next workflow is hill-climbing on the eval, reached through `/claude-api hillclimb`. It begins where eval-building ends. Eval-building gives you a way to measure the app, and hill-climbing is for the developer who has that measurement and wants to move a number on it. Usually that number is the quality score going up, though it is just as often cost or latency going down while quality holds. The eval you built stays fixed throughout, and the changes go into the app's codebase.